**For a drag in the Claude Messages API's computer toolset, I figured `coordinate` is where the drag begins. Do I have that the right way round?**

You have it reversed: `coordinate` is where the drag ends. The `left_click_drag` action, represented by `ComputerLeftClickDragToolUseBlock` with a `ComputerLeftClickDragInput`, clicks and drags the cursor from `start_coordinate` to `coordinate`. Each of the two fields is an array of exactly two numbers, (x, y), where x counts pixels from the left edge and y counts pixels from the top edge. This input begins 100 pixels from the left, ends 500 pixels from the left, and has both points 200 pixels from the top:

```json
{ "start_coordinate": [100, 200], "coordinate": [500, 200] }
```